**Why an uploaded file can fail in a Messages request**

A plain text file of 500 MB fits the Files API's per-file size limit, yet using it in a `/v1/messages` request fails because it is bigger than the context window. That failure is the 400 error Exceeds context window size. A mismatch between file and content block also fails: referencing an image file from a `document` block gives a 400 as well, known as the Invalid file type error.